Claude 3 Opus was the model that professional translators recommended when the manga startup Orange evaluated the capabilities of various AI models. Rei Kuroda of Orange said in Anthropic's case study: "Our existing model couldn't solve several issues, but Claude 3 Opus solved every issue that we had. Our translators were very surprised and strongly recommended Opus for translation."